Whenever a team at a video-editing software company renames a repository, the script that syncs Claude's repository access fails with a `400`. Someone then searches GitHub by hand to learn the new name.

The error response already holds the answer. In the Claude Tag API, offered in beta to Claude Enterprise organizations only, Update Bundle Repositories changes a Claude Tag Bundle's write access and read-only lists. When it returns `repository_renamed`, the `error.details.current_names` field maps each former name to the current one.

The script can handle this itself. On `repository_renamed`, read `error.details.current_names`, replace each former name in the saved list with its current name, and send the list again. The refused request stored nothing, so the retry should carry the full update, including entries that had no problem.